Porting a request that limits Claude to one tool call per response between SDK languages means adjusting how the setting is spelled. Python code writes the `tool_choice` field as `disable_parallel_tool_use`, the same name the Claude API uses. A PHP or Java version of that request uses `disableParallelToolUse`. A Go or C# version uses `DisableParallelToolUse`. Only the capitalization of the first letter separates the two pairs of languages.